**Could someone show me a curl command for archiving an MCP tunnel? I'm not sure what JSON to send.**

You send no JSON. The Claude Admin API's beta Archive Tunnel call is a POST with an empty body, hence `Content-Length: 0`, and the tunnel ID goes in the URL:

```bash
curl https://api.anthropic.com/v1/organizations/tunnels/$TUNNEL_ID/archive \
    -X POST \
    -H 'Content-Length: 0' \
    -H 'anthropic-version: 2026-10-21' \
    -H 'anthropic-beta: mcp-tunnels-2026-05-19' \
    -H "Authorization: Bearer $ANTHROPIC_API_KEY"
```

Double-check `$TUNNEL_ID` first, because archival can't be reversed. This endpoint is also deprecated and will be removed after a migration window. New integrations should use `/v1/tunnels` on the Claude API with the `mcp-tunnels-2026-06-22` beta header and a WIF token scoped to `workspace:manage_tunnels`.